**Q: Help! I edited our Auto mode rules for Claude Desktop on 3P this morning, and now users say Auto mode is off. Did I break something?**

Check the value for mistakes. In Claude Desktop on 3P (third-party mode), a malformed `autoModeRules` value turns Auto mode off on the user's device until you correct it. An unknown member is one example of a malformed value.

The object has five members: the string lists `allow`, `soft_deny`, `hard_deny` and `environment`, and the boolean `classifyAllShell`. Compare your member names against these exactly, including the underscores in the two deny lists. The value is written like the value of `autoMode` in Claude Code's settings, in at most 16,384 characters.